**What did Intuit actually use Claude for in TurboTax?**

Intuit, the global financial technology platform for consumers and small businesses, integrated Claude into its AI financial assistant. The job given to Claude was generating clear and accurate tax explanations for millions of TurboTax customers. Anthropic's customer case study on Intuit credits the integration with two outcomes: more customers successfully filed their taxes in 2024, and helpfulness ratings went up. The assistant is called Intuit Assist for TurboTax, and the explanations appear during federal tax reviews, where a filer sees a summary of the return.